**Reviewing a tool list for caching quirks: the editor entry**

Before enabling prompt caching in a Claude API agent, it helps to go through the tools one by one. Web search and web fetch invalidate the system and messages caches when toggled. Computer use and browser use bring a screenshot effect on the messages cache. One tool that needs no entry on such a list is the text editor, a standard client tool with no special caching interaction. It remains subject to the ordinary `tools` → `system` → `messages` hierarchy, in which a change at one level invalidates that level and everything after it.